**Learning from one's own work: Prosper Global's view of AI in the humanitarian sector**

When Anthropic asked where AI takes the humanitarian sector from here, Nayid Orozco answered in terms of learning. Orozco is AI Solutions and Delivery Manager at Prosper Global, a humanitarian organization with more than 200 programs in 35+ countries, and runs its deployment of Claude.

The argument begins with a diagnosis. According to Orozco, the sector consistently underutilizes the learning that comes from its own work. AI can move it toward using that learning consistently and efficiently. Orozco traced three effects from such a change: better design, better implementation, and greater impact for people in the places where humanitarian organizations work.

The next step concerns the tool. In Orozco's assessment, Claude in particular is well suited to this shift because it is strong at operational research, at learning work, and at analyzing qualitative datasets. Orozco called this exactly the kind of data learning that Prosper Global's work depends on.

The last step concerns who gains. Prosper Global works with a wide range of partners, most of them local. Orozco said that the organization sees real opportunity in helping those partners access and use AI too, in addition to using it itself. Orozco summed up the ambition this way: "The way we most want to influence where AI goes in humanitarian work is pushing the benefits outward to local actors, rather than keeping them inside large organizations."